**Side effects of limiting workspace folders in Claude Desktop**

The workspace folders control in Organization settings > Capabilities lets an Enterprise plan owner limit Claude Desktop to a list of folders, or to none. It is in beta and needs Claude Desktop 4.29.0 or later. Once folders are limited, WSL is blocked, and so is SSH to localhost. The list also doesn't create anything: if a listed folder is missing from a computer, Claude Desktop doesn't make it.